The designer of an online auction house has drawn a page for live sales with the buttons along the bottom, messages on the right, and attendees and device options in side panels. The front-end developer, Mei, needs to display each part individually.

The Zoom Video SDK UI Toolkit provides component methods for this, as listed in the ui-toolkit skill of the partner-built Zoom plugin in Anthropic's knowledge-work-plugins repository. `showControlsComponent()` displays the control bar, `showChatComponent()` the chat panel, `showUsersComponent()` the participants list and `showSettingsComponent()` the settings panel. `hideAllComponents()` hides all components. Each show method takes a container, and the hide-all call takes none:

```javascript
uitoolkit.showControlsComponent(container);
uitoolkit.showChatComponent(container);
uitoolkit.showUsersComponent(container);
uitoolkit.showSettingsComponent(container);
uitoolkit.hideAllComponents();
```

Order matters: the skill says never to call components before `joinSession`, the method that starts the video session.